# Existing code and future code: how three html-plan blocks differ

Plans made with the html-plan plugin, from Anthropic's claude-plugins-community repository, mix code that is already in the repository with code that is only proposed. Pack, the script that bundles the page into one file, can read the first kind from disk. The blocks handle the two kinds differently.

| Block | Exists | Does not exist yet | Changing it |
|---|---|---|---|
| `doc-calls` (call trees) | `@ path:line`; pack embeds ±6 lines | a missing file opens nothing | marks in column 0 |
| `doc-schema` (data shapes) | `src="path" lines="a-b"` fills the block | written in the block's own text | `diff` |
| `doc-code` (code slices) | `src` plus `lines="a-b"` | pasted sketch | `diff` and `file="path"` |

**Call rows.** Pack finds a row's file through `--root <repo>` or `ref="<sha>"`, so every row needs its location. A new function in an existing file cites the line it follows. The important new function or file deserves a level-3 claim, the tree level showing code, with a sketch; tapping the row then opens that claim as well.

**Schemas.** With `diff`, changed lines start with `+` or `-` and all others start with a space. A reader may comment on a line or press **Edit**, and the edit returns as a diff.

**Code.** `lines="40"` selects one line. Pack reads the file under `--root` and stamps the commit when that folder is a git checkout; `ref="<sha|branch>"` reads from git instead. Code not yet written carries "sketch" in its `title`, with `lang` for highlighting and `start="38"` to set the first line number.

**Code diffs.** These are pasted unified-diff lines, one file per block, with no lines cut from the middle of a hunk. Either `start="N"` or an `@@ -a,b +c,d @@` header numbers the gutter. A diff is already a proposal and goes without the "sketch" label.